`user_input` is an optional block at `tools.agent_toolset_20260401.configs.web_fetch.url_sources.user_input` in the `anthropic_beta_agent` resource of the Anthropic Terraform provider. It controls whether URLs written in the text of user messages may be fetched by the Managed Agents agent's `web_fetch` tool. Two options exist: `all`, the default, and `none`. Unlike the neighbouring `server_tool_results` and `client_tool_results` blocks, it has no `only` or `except` list.

```terraform
# inside tools.agent_toolset_20260401.configs.web_fetch.url_sources
user_input = { none = {} }
```